**Executing tool calls when your own scheduler claims the work**

An energy utility's in-house scheduler already claims work items for a meter-data agent in a self-hosted Claude Managed Agents environment (beta, header `managed-agents-2026-04-01`). The developer has started hand-writing code to answer the agent's tool calls.

The session tool runner does that job for a single session, given its ID and a tool list. In Go it is `client.Beta.Sessions.Events.NewToolRunner()`, in Python `client.beta.sessions.events.tool_runner()`, and in TypeScript `client.beta.sessions.events.toolRunner()`.

Pass the list as `Tools` (Python, TypeScript: `tools`). To build it, set up `AgentToolContext`, the execution context for tool calls, yourself and call `agenttoolset.BetaAgentToolset20260401(env)`.

The runner also accepts `MaxConcurrentCalls` (Python: `max_concurrent_calls`; TypeScript: `maxConcurrentCalls`), the same option that `EnvironmentWorker` has. It limits how many of a session's tool calls run at once and defaults to 1. Higher values require tools that are safe to call concurrently.